Only one call in a Java bakery pre-order app matters enough for strict checking: the one where Claude drafts the morning's baking list. The developer wants a badly typed reply caught on that line and would rather leave the shared client untouched.

Two forms in the Anthropic Java SDK check that a single response is completely well-typed. The first chains `validate()` onto the call and assigns the result to a `Message`. The second builds a `com.anthropic.core.RequestOptions` object with response validation switched on and hands it to `create()` as the second argument.

```java
import com.anthropic.core.RequestOptions;
import com.anthropic.models.messages.Message;

Message chained = client.messages().create(params).validate();

Message perRequest = client
    .messages()
    .create(params, RequestOptions.builder()
        .responseValidation(true)
        .build());
```

The app's other calls keep the default, under which `AnthropicInvalidDataException` is thrown only on direct access to a mismatched property.